The `estate-and-tax-brief` skill in Anthropic's Claude for Financial Advisors plugin handles a `NOT CONNECTED` return from its estate-plan or tax look-back read the same way. Claude says Wealth.com isn't connected in this session and offers a fallback: connecting it, or the advisor pasting or uploading a trust/estate summary (a trust schedule of assets, attorney letter or their own notes) or a prior-year return or tax summary. The brief is written without waiting, with that part marked "— pending estate documents" or "— pending tax documents", and anything provided later is folded in.